Untrusted content, in Anthropic's four-question framework for assessing agent risk, means anything an attacker could plausibly write or alter. The examples that Deputy CISO Jason Clinton gives are outside email, the open web, third-party documents and public repositories. It is the subject of the first question, "What untrusted content does it ingest?" If the answer is "nothing," Clinton says the agent-specific risk is near zero and reviewers should move quickly.